**`anthropic-efs-review-removal`**

`anthropic-efs-review-removal` is the review role's removal source identity (an `aws:SourceIdentity` value) in the Enterprise Frontier Safeguards (EFS) Terraform file for a customer-held Amazon S3 bucket on Claude Platform. It can list and delete object versions under `review-cases/*`, `review-summaries/*` and `review-notices/*`. A `StringNotEquals` condition keeps it out of the role's S3 write, read and `s3:ListBucket` statements.

```hcl
{
  Sid    = "ReviewRemovalDeletesVersions"
  Effect = "Allow"
  Action = "s3:DeleteObjectVersion"
  Resource = [
    "${local.bucket_arn}/review-cases/*",
    "${local.bucket_arn}/review-summaries/*",
    "${local.bucket_arn}/review-notices/*",
  ]
  Condition = { StringEquals = { "aws:SourceIdentity" = "anthropic-efs-review-removal" } }
},
```